A blind developer works in Apple Terminal on macOS and relies on sound cues. Some time after setting up the Claude Code CLI, he notices that the terminal no longer beeps, and he hesitates to run the setup command again in case it silences something else.

Claude Code's `/terminal-setup` command and its first-run terminal setup prompt normally turn off the Terminal profile's audible bell. Claude Code's screen reader mode changes this: in that mode, `/terminal-setup` leaves the bell setting unchanged so that the terminal bell stays audible.

Leaving the setting unchanged does not repair it, however. If an earlier run turned the bell off, he has to switch it back on himself. In Apple Terminal, he opens Settings → Profiles → Advanced and enables "Audible bell". Later runs of `/terminal-setup` in screen reader mode will not touch it.